**Two conditions on the `kubernetes` Vault login**

`kubernetes`, set under a `hashicorp_vault` secret store, makes a self-hosted Claude Managed Agents server log in to HashiCorp Vault with its pod's service account token. First, it requires your own Kubernetes install in which the server pod has that token. Pods created by the server Helm chart have none, which rules the method out there. Second, the Vault Kubernetes role has to be bound to the server's namespace and service account. Don't bind it to `cma`, the namespace of the sandboxes.

```yaml
secret_store:
  type: hashicorp_vault
  address: https://vault.internal:8200
  prefix: cma-server/prod/
  kubernetes: { role: cma-server }
```